A 400 error that shows up on a Claude API summarization call, or on the turns after the summary is adopted, can come from one field. With on-demand compaction (beta `compact-2026-09-04`), neither the request that sets `"compaction": {"type": "summarize"}` nor a request whose history holds the signed `compaction` block may send a remaining task budget. The field to remove is `output_config.task_budget.remaining`.